**Help-desk thread: a WSL user's first week with `ant`**

**Ticket from Dana:** I'm on Windows. I installed `ant`, the Claude API's command-line tool, inside Windows Subsystem for Linux (WSL) using the curl install command, and I signed in there. The code that I launch outside WSL doesn't find my sign-in.

**Reply:** Installing inside WSL with the curl command is the right approach on Windows. Because you signed in from inside WSL, run your code inside WSL as well, so that it finds the sign-in.

**Dana:** Thanks. Next question: `ant messages create` printed a large JSON object, and I expected only text. Is something misconfigured?

**Reply:** Nothing is wrong. That command outputs the full Messages API response object. You should see `model`, `id`, `type` set to `"message"`, and `role` set to `"assistant"`. The reply sits in the `content` array of blocks. You also get a `stop_reason` such as `"end_turn"`, plus `usage` with `input_tokens` and `output_tokens`.

**Dana:** Should I install `jq` to extract a field? Do I need my old `curl` paging loop for list endpoints?

**Reply:** Neither is necessary. The `--transform` option runs a built-in query that extracts response fields, and `ant` paginates list endpoints on its own.

**Dana:** Last one. I switch between bash and fish. Is there shell completion?

**Reply:** The CLI ships scripts for bash, zsh, fish and PowerShell, and `ant @completion <shell>` generates them. These are the commands for your two shells:

```bash
ant @completion bash > /etc/bash_completion.d/ant
ant @completion fish > ~/.config/fish/completions/ant.fish
```